Rosa, an event planner, is working in a Google Slides deck and asks Claude to pull details from last year's recap, which sits elsewhere in her Drive. She wants to know how far it can reach.

Google restricts Claude for Google Workspace (beta; Pro, Max, Ultra, Team, and Enterprise plans) to the single file it is opened in, with two exceptions. If Rosa or her admin grants the Sheets permission for native Google charts, Claude can read, change and delete any spreadsheet she can open, from Docs, Sheets, and Slides alike. That permission reaches spreadsheets only. The second exception is the Google Drive MCP, a connection to Drive that is off by default: when it is connected, Claude can use it to see other files. Rosa can also attach a reference file to her message.